On Google Cloud, both the Google managed and the Anthropic managed forms of Claude Models offer schema-constrained output at stable status. The AWS options with that status are Amazon Bedrock, Amazon Bedrock (bedrock-runtime), and Claude Platform on AWS. Microsoft Foundry and the Claude API complete the list of platforms where the feature, named structured outputs, is stable.